A tutoring app built by Nadia in Java keeps very long conversations with Claude. She wrote her own routine to shorten old turns and wonders whether the API has something built in that her SDK can send.

It does, in beta. Version 2.63.0 of the Anthropic Java SDK, released on 2026-09-15, added the `compaction` parameter and signed compaction blocks (beta), with the parameter modeled as a `CompactionConfig` union. Nadia needs 2.63.0 or later to find those types.

The release listed further API additions: `thinking_mismatch_allowed` entries in `input_transformations` (also beta), auto mode tool permissions for Managed Agents, and `url_sources` on the web fetch tool. For administration code, it added a `workspace_id` parameter to user profiles methods and enum types for workspace data-residency geo fields.